Draup for Sales, a Claude marketplace plugin for business-to-business sellers, provides an account profile and financials for a company. According to Draup's listing, this covers what the company does, where it operates and its revenue. It also includes IT spend and research and development (R&D) spend, along with revenue broken down by business unit and by region.